A freight forwarder's assistant checks customs status through a slow broker system. While it waits, the app logs a note for Claude, "Broker still processing," as a message of its own, and adds the broker's answer in the next message. That sequence is refused with a 400.

The broker check is an async tool on the Claude Messages API: the call got a running result first, and the answer is a late result, a later `tool_result` for that call. The note sits in a separate `user` message right before it. Since the API merges consecutive `user` messages, the note counts as content ahead of the result, producing `` `tool_result` blocks must come before other content ``.

Two fixes work for this layout. Move the content so that it follows the results, which suits something like a shipper's question that Claude should answer. Or drop it, which suits this stale note.